**MCP field names by SDK language**

`mcp_servers`, `mcp_server_name`, `default_config`, and `permission_policy` configure Model Context Protocol (MCP) servers and their toolsets in Claude Managed Agents (beta). The Java, PHP, C#, and Go SDKs spell these fields differently:

| Field | Java, PHP | C# | Go |
| --- | --- | --- | --- |
| `mcp_servers` | `mcpServers` | `McpServers` | `MCPServers` |
| `mcp_server_name` | `mcpServerName` | `McpServerName` | `MCPServerName` |
| `default_config` | `defaultConfig` | `DefaultConfig` | `DefaultConfig` |
| `permission_policy` | `permissionPolicy` | `PermissionPolicy` | `PermissionPolicy` |